A board member at a youth mentoring nonprofit asks Priya, the program director, a blunt question: how will anyone know whether introducing Claude worked? Priya had planned to ask around informally after a while.

The Claude for nonprofits admin guide places this decision at the very start, in the Foundation phase, which is the technical setup and access stage of its four-phase rollout. It recommends two actions. Admins define success metrics, drawing on two sources: the usage analytics dashboard and surveys. They also plan a change management strategy and attach success criteria to it.

So before the pilot begins, Priya writes down which dashboard figures and which survey results will count as success, and she builds those criteria into her plan for managing the change. Usage analytics can be viewed on Team and Enterprise plans.